**System prompt page for Claude Opus 5.6**

The Claude Opus 5.6 system prompt page, at https://platform.claude.com/docs/en/release-notes/system-prompts/claude-opus-5-6, publishes the system prompt that this model runs with on claude.ai and in the Claude apps. A system prompt is the set of instructions given to the model ahead of a conversation. The page sits in the release notes area of the Claude Platform documentation, and its address ends with the model's ID, `claude-opus-5-6`.